**Owner and Primary Owner: their part in serving a tunneled MCP server**

Owner and Primary Owner are the claude.ai roles that add the custom connector for an MCP server served through a Claude Enterprise MCP tunnel. Their step is half of the work. The other half is a route, a name-to-URL mapping added to the tunnel stack that runs on your clusters or hosts. Every MCP server needs its route and exactly one custom connector. Where the route was created earlier and only the connector is missing, adding the connector is the only remaining task.